**Giving a custom model its own rates**

A model called `my-custom-model`, with an input rate of 2.0 and an output rate of 8.0, can have those rates recorded for an eval hill-climbing loop on a Claude-powered app (`/claude-api hillclimb`). They go in the state file `_state.json`, keyed by model name, under the optional `prices`:

```json
"prices": {"my-custom-model": {"in": 2.0, "out": 8.0}}
```

Display labels and units are set elsewhere in that file. `cost_usd` with unit `$` and `latency_s` with unit `s` are described through `perf_fields`.